Adaptive thinking, where Claude determines for every request whether to think and for how long, tends to produce less thinking per request as a conversation grows longer. A difficult question that arrives late in a long conversation should therefore be steered from the prompt. One way to steer a single turn on the Claude API is to end that user message with `Please think hard before responding.`